**How a federation rule can open Claude API access to a whole cluster**

Any pod in a Kubernetes cluster can get a federated Anthropic token if the Workload Identity Federation rule, which decides whose tokens may be exchanged for Claude API access, names neither a namespace nor a service account. All service account tokens have a `sub` claim beginning with `system:serviceaccount:`, so a wildcard placed right after that text covers them all. The setting with this effect is a `subject_prefix` of `system:serviceaccount:*` in the rule's `match` block.